**Q: I'm new to this. Our Zoom virtual agent campaign works fine on the website, but in the Android app it doesn't work at all. Where should I start looking?**

Start with two verifications from the Zoom plugin, a partner-built Claude plugin in Anthropic's knowledge-work-plugins GitHub repository. The Android troubleshooting page of its virtual-agent skill describes your symptom as "Campaign Works on Web but Not Mobile".

First, look at the campaign's targeting and verify that it includes mobile. Second, look at the WebView build of your Android app and verify that it uses the same API key and environment pair. The page treats the key and the environment as a pair, so compare both values with those of the working web setup.